The `delivery` object appears on some `user` messages in Claude Tag transcripts returned by the Compliance API remote session endpoints, which are available only to Claude Enterprise organizations. It describes how a message arrived and, where that was recorded, who sent it. Claude Tag sessions can receive messages from other Claude sessions and Slack posts from other bots outside a person's turn, and most of those messages are returned with the role `user` and this object attached.